Hannah runs a small newsletter business and starts every morning by pulling together a summary for her team. She would like it to be done before she wakes up, with nobody pressing a button.

The launch-your-agent skill, which helps founders build on Claude Managed Agents from Claude Code, keeps an examples bank with an archetype called "Recurring compliance / digest scan". It comes from the scheduled-deployments docs and the launch blog post. The archetype is a scheduled sweep, such as a weekly compliance scan, a nightly data sync or a daily digest, that runs and files its report without anyone present. Hannah's case is the daily digest. The docs' own running example is the weekly scan:

```
0 20 * * 5    America/New_York
```

Next directions in the bank are a limited-networking allowlist, webhook notifications, and outcome grading per run.